The `authorization: Bearer` header is where a curl-based federated workload puts its token when calling the Claude Admin API. With curl, the workload must first exchange its identity token (a JWT) for a short-lived `org:admin` bearer token, using the same token exchange as any other Workload Identity Federation workload. The Anthropic SDK and the `ant` CLI remove that chore. They exchange on the first request, then read the identity token again and repeat the exchange before the access token expires.